**`run_tool` and its `batch_tool` case**

`run_tool` is the main Python function that runs the tool Claude has requested, selecting it by name. To support the batch tool, which lets Claude invoke several other tools simultaneously, `run_tool` needs one more branch:

```python
elif tool_name == "batch_tool":
    return run_batch(tool_input)
```

The branch forwards the request to `run_batch`, the function that loops through the batch's invocations and returns their results. This wiring step is part of the batch tool implementation in the Claude Academy course "Claude with Amazon Bedrock".